**Worked example: investigating rising costs with Meta Ads Skills by PaidSync.ai**

Suppose an advertiser notices that cost per result on Facebook and Instagram has climbed and installs Meta Ads Skills by PaidSync.ai from the Claude marketplace to look into it.

**Step 1: choose the data route.** The plugin can read exports from Ads Manager, or it can operate live through the connector it bundles, which is listed as Paidsync and connects to `mcp.paidsync.ai`. This advertiser picks the live route.

**Step 2: check the ads themselves.** The advertiser runs `meta-creative-fatigue`, the skill that finds ads wearing out. For each ad, it compares the first half with the second half on CPM (cost per thousand impressions), link click rate, frequency and cost per result, then adds the fatigue flag and ad rankings that come from Meta.

**Step 3: check the targeting.** Next comes `meta-audience-overlap`, which looks for ad sets aimed at the same people. Locations, ages, custom and lookalike audiences, exclusions and interests are compared across active ad sets, and any pairs competing in one auction are flagged.

**Step 4: check the money.** The advertiser finishes with `meta-budget-bid-review`. Its review takes in campaign or ad set budgets, how the budget spread compares with results, bid strategy, cost or ROAS (return on ad spend) goals, and month-end pacing against the monthly budget.

**Step 5: decide on changes.** PaidSync.ai's listing states that the skills ask for the user's approval before any change, so by that account the advertiser is asked before anything is altered.